**One pinned agent among unpinned teammates**

Two arrangements pass validation for a Claude Managed Agents (beta) team: nobody pins an inference geography, or the coordinator and all roster members pin the same one. A coordinator with a pin and a delegate without one fits neither, and the API answers with a 400 validation error. The error can arise while saving the agent or at `sessions.create()`, if a `model` override alters a pin. The field to compare on every agent is `model.inference_geo`.